**Q: Zoom plugin polling example for user activation: how often does it check, and when does it give up?**

A: Every 5 seconds, for up to 5 minutes, by default. The function `waitForUserActivation` in the Zoom plugin's "User and Meeting Creation Chain" use case (Anthropic's knowledge-work-plugins repository) has this signature:

```javascript
async function waitForUserActivation(userId, accessToken, maxWaitMs = 300000, pollIntervalMs = 5000)
```

Each pass through its loop fetches the Zoom user and returns the user object as soon as `user.status === 'active'`. Otherwise it logs the current status and sleeps for `pollIntervalMs`. If `maxWaitMs` runs out first, it throws:

```javascript
throw new Error(`User ${userId} did not activate within ${maxWaitMs}ms`);
```

Both limits are parameters, so a caller can pass different values.